A running total of Claude's reasoning tokens during a stream is built by addition, because each estimate from the Claude API covers only the tokens since the one before it. Some events have no estimate and report `null`. The figures are approximate, so code that needs billed tokens should read `usage`. The per-event numbers are the `estimated_tokens` values in `thinking_delta` events, available in beta with the `thinking-token-count-2026-05-13` header.